**Allowed link URIs: a worked example**

Suppose a Claude directory connector's **Allowed link URIs** field contains:

```text
https://example.com
https://docs.example.com
example-app
```

After a real user gesture, its MCP App's `ui/open-link` requests to `https://example.com/pricing` and `https://docs.example.com/getting-started?ref=claude` open immediately, as does `example-app://open/project/123` except in Claude Desktop. The confirmation modal still shows for `https://blog.example.com`, whose subdomain isn't listed, for `http://example.com`, which isn't HTTPS, and for `https://example.com.attacker.net`, which has a different hostname.